# Code review: a fixed wait before reading batch results

**Context.** The change sends requests to Claude with the Message Batches API, which handles them asynchronously, through the beta namespace of the Anthropic Python SDK. `client` is an `anthropic.Anthropic()` instance.

```python
response = client.beta.messages.batches.create(requests=batch_requests)
time.sleep(30)
for result in client.beta.messages.batches.results(response.id):
    print(result.result.type)
```

**Comment 1: the 30-second sleep.** In the Claude Cookbook tutorial of October 8, 2024, a four-request batch did end about 29 seconds after creation (00:23:58 to 00:24:27 UTC), following six polls that returned `in_progress`. That is the timing of a single run and guarantees nothing for this batch.

**Comment 2: no status check.** While a batch was `'in_progress'` in that tutorial, `results_url` and `ended_at` were both `None`, and they were populated only at `'ended'`. The tutorial accordingly reads results after the batch finishes, using one helper that polls `retrieve` and another that iterates over `results`.

**Comment 3: unlabeled output.** Each result includes the `custom_id` of its request, for instance `simple-question` or `multi-turn`, next to its own result type. Printing the type alone loses the link to the request.

**Suggested revision:**

```python
def monitor_batch(batch_id, polling_interval=5):
    while True:
        batch = client.beta.messages.batches.retrieve(batch_id)
        if batch.processing_status == "ended":
            return batch
        time.sleep(polling_interval)

def process_results(batch_id):
    for result in client.beta.messages.batches.results(batch_id):
        print(result.custom_id, result.result.type)

batch_status = monitor_batch(response.id)
if batch_status.processing_status == "ended":
    process_results(batch_status.id)
```